**Conversations on Claude Fable 5.1 work until a user resumes one after a deploy, then thinking breaks. We store chats through an ORM. Where should I look?**

Two places. First, check how replay works. If you rebuild messages from database or ORM objects, any loss in that round trip alters the history. Replay from the stored wire JSON, meaning the exact payload exchanged with the Claude API.

Second, check what happens at startup. A restart, a resume, a deploy or a new template version may re-render the system prompt or the opening message, giving an old conversation different text.

Either one matters because preserved thinking ties each thinking block's `signature` to the system prompt, tools and prior messages as they were sent, and the API requires a match on replay.